Where does the beta name go when a Claude Message Batch (asynchronous Messages API requests) needs a beta feature? It is set at the batch level, beside `.addRequest(...)`, and stays out of the per-request `Request.Params` builder that holds `.model()` and `.maxTokens()`. In the Claude Java SDK that means calling `.addBeta(...)` on the `BatchCreateParams` builder from `com.anthropic.models.beta.messages.batches`.

```java
client.beta().messages().batches().create(BatchCreateParams.builder()
    .addBeta(betaName)
    .addRequest(BatchCreateParams.Request.builder()
        .customId("request-1")
        .params(BatchCreateParams.Request.Params.builder()
            .model(model)
            .maxTokens(16000L)
            .addUserMessage("Summarize climate change impacts")
            .build())
        .build())
    .build());
```